**Q: Is there a length limit on the `name` of an agent in a Claude Code plugin? A script generates ours and some come out very long.**

Yes, the limit is 256 characters. When a plugin agent's frontmatter `name` runs longer than that, Claude Code disregards the value and takes the agent's name from its file instead. This is the same fallback it uses when the `name` field is absent.

For example, suppose a plugin called `my-plugin` contains `agents/security-reviewer.md` with a 300-character `name`. The agent is named `my-plugin:security-reviewer`, after the file. Have your script keep each value to 256 characters or fewer if you want the generated names to take effect.